At a regional museum, Oluwaseun is cataloguing old photographs along with their typed captions. He wants to hand both to an agent and has to decide in what form each file should be supplied.

The beta Managed Agents API on Amazon Bedrock defines one union type for where a document's content comes from and another for images:

```
BetaManagedAgentsBedrockDocumentSource = BetaManagedAgentsBase64DocumentSource or BetaManagedAgentsPlainTextDocumentSource
BetaManagedAgentsBedrockImageSource = BetaManagedAgentsBase64ImageSource
```

A document source has two variants, base64 and plain text. An image source has a single variant, base64. Oluwaseun therefore has a choice for the captions, which can go as `BetaManagedAgentsPlainTextDocumentSource` or as `BetaManagedAgentsBase64DocumentSource`. For the photographs there is no choice to make on Amazon Bedrock: each one is supplied as a `BetaManagedAgentsBase64ImageSource`.